The `SKILL.md` body, the main instructions of an Agent Skill, should stay under 500 lines for optimal performance. Once Claude loads the file, every token in it competes with conversation history and other context. Content beyond the 500-line mark should be split into separate files using progressive disclosure patterns, in which `SKILL.md` points to reference files and Claude reads them only when a task needs them. Those extra files consume no context tokens until they are read.